OpenArt's agents are powered by Claude, according to OpenArt's listing on the Claude Marketplace. The listing says they take two inputs, a brief and the assets that a user already has, and turn them into finished video, images and audio. It also states that leading creative models are available in one place on the OpenArt platform.